Matter workspaces, the feature of Anthropic's privacy-legal plugin (claude-for-legal repository) that separates one client's context from another's, are off by default. In-house users have one client and run from practice-level context only, so they have no need for them. Workspaces turn on in one of two ways: at the cold-start interview, the plugin's first-run setup, for users in private practice, or when the user edits `## Matter workspaces` in the practice-level CLAUDE.md, the file holding the practice profile.